**Answers that fit within our `max_tokens` on Claude Haiku 4.5 get cut short on Claude Haiku 5.5, and screenshot requests use far more tokens. Why?**

Three things changed, and your old numbers reflect none of them.

1. **Text.** Claude Haiku 5.5 turns the same input text into approximately 30 percent more tokens than Claude Haiku 4.5 does, varying by content. A `max_tokens` limit tuned for Claude Haiku 4.5 might cut off equivalent output.
2. **Images.** Large images count as more visual tokens, which raises cost. A 2,000 by 1,500 pixel image costs about 2.5 times as many as on Claude Haiku 4.5.
3. **Thinking.** Requests without a `thinking` parameter run with adaptive thinking.

Recount your prompts with `model` set to `claude-haiku-5-5`, then revisit `max_tokens` and recompute cost estimates with Claude Haiku 5.5's prices.